Overnight, a catering group's audit job re-fetched archives for its whole collection of previously reviewed Claude plugins, because all of their scan results suddenly looked different. Every scanned plugin in the response read `scan_unavailable`.

In the Plugins API for Claude Enterprise organizations, that pattern means results might be unavailable. When every scanned plugin in a response reads this way, the job should skip its tests on `content_scan` (the scan result) for those plugins in that run. It also should not count the reading as a scan change, which is what normally prompts downloading an already reviewed version again.

The value still deserves attention in two cases. Flag a plugin that reads `scan_unavailable` when others do not, and flag one that does so in several runs in a row. The second check requires the job to remember results from earlier runs.